Logging which subagent Claude starts takes a few steps in the Python Claude Agent SDK. Inside the `async for message in query(...)` loop, skip messages without content and walk through the blocks in `message.content`. The subagent's name comes from `block.input.get('subagent_type')`, but only on blocks that pass this test:

```python
isinstance(block, ToolUseBlock) and block.name in ("Task", "Agent")
```

Both names appear because `tool_use` blocks called the tool `"Task"` before Claude Code v2.1.63. The type check needs `from claude_agent_sdk import ToolUseBlock`.